**Q: I've had a solid CLAUDE.md going for a while and I'm curious what the next step up looks like. Is there a more advanced way to keep project knowledge around in Claude Code?**

One advanced option is a notes directory, a pattern used by one engineer on the Claude Code team. It has three parts:

1. Tell Claude to maintain a notes directory for every task and project.
2. Have Claude update the notes after every PR.
3. Point `CLAUDE.md`, your file of rules for Claude, at that directory.

In this arrangement Claude does the upkeep of the notes, and `CLAUDE.md` refers to them. It is an individual engineer's workflow, and setups differ, so experiment to see whether it works for you.